**Q: Our sandbox code uses a partner company's API key. Why would a file download give 404 while a Messages request gives 403?**

Both come from the same restriction. In Claude Managed Agents (beta), when code in a `limited` cloud sandbox uses a key owned by an organization other than the session's, file upload and download requests fail with 404. Other Files API requests fail with 403, as do Messages API, Message Batches API, Models API and similar requests. One exception in the code returned: a Messages API request that redeems a fallback credit can get 400 or 403. These errors reach sandboxes in stages from December 14, 2026.